**Question:** Our negotiation-practice bot uses the Claude API. After old context gets summarized, must Claude work purely from that summary, or can some real messages survive?

**Answer:** You pick. Threshold compaction, a beta Messages API feature enabled with the `compact-2026-01-12` header and a `compact_20260112` edit, summarizes older context into a `compaction` block once input tokens reach your trigger. From there you have two routes. One is to continue from the summary alone, appending each response's full content to your history as usual. The other is to set `pause_after_compaction` on the edit, so the API pauses after compacting, and then reinsert recent turns word for word after the `compaction` block. If the exact wording of the latest offer matters to your bot, take the second route.